A backend engineer named Tomás moved his nightly inventory agent to AWS, but his update script still points at `api.anthropic.com`. He needs the address that AWS traffic should go to.

For Claude Platform on AWS, the Managed Agents Update Deployment endpoint (beta) lives on a regional AWS hostname. A deployment is a configured instance of an agent, and its ID goes at the end of the path:

```
https://aws-external-anthropic.$AWS_REGION.api.aws/v1/deployments/$DEPLOYMENT_ID
```

The region is part of the hostname itself, between `aws-external-anthropic.` and `.api.aws`, so Tomás sets `AWS_REGION` before the URL is built. The path `/v1/deployments/{deployment_id}` matches the direct Claude API, and the method is POST. Changing the host alone is not the whole move, because requests on Claude Platform on AWS are signed with AWS SigV4 instead of carrying an Anthropic API key as a bearer token.